The self-hosted Agent Proxy for Claude Code is in public beta and can run on a Linux VM or in a Kubernetes pod. The pod option has two preconditions, and both must hold before any key goes into a Kubernetes Secret: nothing else reads the proxy's secrets, and nothing else changes the proxy. If you can't confirm both, run the proxy on a VM and don't place the Agent Proxy key in that cluster.